**How to pair a checkpoint's signature lines with keys, using curl**

Two Compliance API requests supply what is needed to find the key behind each signature on a checkpoint, the signed statement of size and root hash for the beta Access Transparency transparency log. The commands assume an organization-level Compliance Access Key. A parent-organization key must also pass the `organization_id` query parameter.

```bash
curl --fail-with-body -sS \
  "https://api.anthropic.com/v1/compliance/transparency_log/checkpoint" \
  -H "x-api-key: $ANTHROPIC_COMPLIANCE_ACCESS_KEY" \
  -H "anthropic-version: 2026-10-21"

curl --fail-with-body -sS \
  "https://api.anthropic.com/v1/compliance/transparency_log/keys" \
  -H "x-api-key: $ANTHROPIC_COMPLIANCE_ACCESS_KEY" \
  -H "anthropic-version: 2026-10-21"
```

1. **Fetch the checkpoint live.** A cached copy hides the log's current size and makes newly served events look uncovered.
2. **Split the text at the blank line.** The response is a `text/plain` C2SP signed note. Origin, decimal tree size and base64 root hash come before the blank line, and one signature line per signing key comes after it.
3. **Write down your own origin.** It is `axt.anthropic.com/<organization UUID>`. The keys response also has an `origin` field beside `type` and `log_keys`, but that field is informational and is not the value to compare with.
4. **Read each signature line.** It begins with an em dash (U+2014), names an origin and ends in base64. Ignore a line whose name is not your origin.
5. **Decode the base64.** The first 4 bytes are the `key_hash`, and the remaining bytes are the signature.
6. **Look up the key.** Express the 4 bytes as eight lowercase hex digits and find the `log_keys` entry with that `key_hash`. Ignore the line if you hold no such key.
7. **Check `algorithm`.** Skip the key if you do not support its type. Otherwise verify with `public_key`, which is base64 DER `SubjectPublicKeyInfo`.